**Validation endpoint support and `wag` credentials**

Claude Managed Agents has a validation endpoint for OAuth credentials, and `wag` credentials fall outside what it supports. A workload authorization grant (beta) is checked by running a session that calls one of the MCP server's tools instead. During that test, the server's own logs or dashboard, when it offers them, serve a second purpose: they let you confirm that the call appears under the agent you expect.